Giving a colleague shared access to the conversation where Claude runs your threads isn't possible, and neither is combining two such conversations into a single one. Each has exactly one user it belongs to. Both restrictions, no sharing with another user and no merging, are limitations of Projects in Claude Code, the public beta feature on Pro, Max, Ultra, Team, and Enterprise plans.